`--client-id` and `--client-secret` are flags used with the `claude mcp add` command in Claude Code, Anthropic's agentic coding tool. They supply pre-configured OAuth client credentials, a capability added in version 2.1.30. The credentials are meant for MCP servers that don't support Dynamic Client Registration, and the changelog names Slack as an example of such a server.